A Claude Code dynamic workflow, a script coordinating many subagents, may start in auto permission mode without the usual first-launch approval, and may run without displaying the `Large workflow` warning. In the same kind of session, subagents that Claude creates through the Agent tool aren't held to the session's concurrent subagent limit. All three behaviors have one cause: the user has already opted in to large runs by enabling ultracode, the setting in which Claude plans workflows for substantive tasks on its own. The exemptions last as long as ultracode stays on.